Every quarter, a travel booking company's data engineer wants a program to pull the claude.ai projects that people really used, so that each one can be labeled by region with no manual download.

The Claude Enterprise Analytics API lists projects with activity in the period that a request asks for. It has one call per kind of project. Get Chat Project Usage covers classic projects, where activity means chat activity. This endpoint covers the new projects experience:

```
GET /v1/organizations/analytics/projects
```

Both return the ID in `project_id`. The organization must have the Analytics API turned on, and the request needs the `read:analytics` scope. An organization with both kinds of project calls both and passes the collected `project_id` values to Claude Platform's project tag endpoints, which are in beta. Projects with no activity in the period aren't listed.